**Q: Okay, I just created my Sign in with Claude app! Where's the client ID, do I need to hide it, and how do I add branding and a second callback address?**

The client ID is shown on the new app's page in the Claude Console. It is a public value, so it needs no hiding.

Branding lives on the **Appearance** tab: enter your homepage, click **Save changes**, and then upload the logo.

The callback address is called a redirect URI, the place the browser returns to after sign-in. When your product and your connector use different ones, add the other on the **Settings** tab and click **Save changes**. Signing in with Claude is in beta, so behavior can change.